Wen, a developer on an agency integration team, was handed a key and told to pull admin events from Claude for Government by Friday. Nobody told her which address to call or where the key goes.

The Claude for Government Compliance API, a read-only audit event endpoint, takes a GET request. The address has two parts: the Claude for Government host, which is the domain name in the address of the organization admin portal, and the fixed path `/gateway-api/v1/compliance/activities`. The key travels in the `x-api-key` header.

```http
GET https://<claude-for-government-host>/gateway-api/v1/compliance/activities?since=<start-time>&limit=500
x-api-key: <your-compliance-api-key>
```

Here `since` sets the earliest event time and `limit` caps the events per page. If Wen is unsure of the host, her agency's Anthropic representative can confirm it.